**My team uses the Google-managed Claude models on Google Cloud. What npm package do we need for our TypeScript service?**

For Claude Models on Google Cloud (Google managed), install Anthropic's Vertex package:

```bash
npm install @anthropic-ai/vertex-sdk
```

The client class it provides is `AnthropicVertex`. Check which offering you have before installing, since the TypeScript SDK supports two on Google Cloud, and their names differ only in who manages them. The Google managed one pairs with `@anthropic-ai/vertex-sdk` and `AnthropicVertex`. The Anthropic managed one uses a separate beta client, `AnthropicGoogleCloud`, from `@anthropic-ai/google-cloud-sdk`. As your team is on the Google managed offering, `AnthropicVertex` is the class you want.